`managedMcpServers` takes the remote Microsoft 365 connector entry when administrators manage Claude Desktop on 3P configuration directly through JSON or a plist. The entry to add is:

```json
{
  "name": "m365",
  "url": "https://microsoft365.mcp.claude.com/mcp",
  "transport": "http",
  "oauth": {
    "clientId": "DESKTOP_CLIENT_APPLICATION_ID",
    "tenantId": "DIRECTORY_TENANT_ID",
    "scope": "api://07c030f6-5743-41b7-ba00-0a6e85f37c17/access_as_user offline_access"
  }
}
```

Set `clientId` to the Application (client) ID of the desktop client app registered in Entra, and `tenantId` to the Directory (tenant) ID. In FedRAMP and GovCloud deployments, the connector URL and the app ID in `scope` differ, and the Anthropic representative provides both.